The CMEK key, or customer-managed encryption key, of a Claude Platform organization doesn't apply to data that isn't at rest. It also doesn't apply to data whose TTL (time to live) is shorter than 24 hours. Anthropic's key encrypts both kinds instead, and cache is the example that Anthropic gives. The features that store such data stay available.